For months, a recruiter has had Claude act on web pages through an extension in Chrome. After reading that the desktop app now includes a browser of its own, he worries that his routine has changed, and he also wants to try the new option.

His routine is intact. For anyone who already uses the Claude in Chrome extension, it keeps working and stays the default browser in Claude Cowork. For everyone else, Claude uses the built-in browser, which Anthropic announced on August 26, 2026 for the Claude desktop app.

To try the built-in browser, he opens Settings → Cowork → Preferred browser and changes the selection. The switch can be made at any time, so he can go back to Claude in Chrome from the same setting when the work is on a page he already has open.